**Finding the right `using` line when tracing Claude API calls in C#**

When OpenTelemetry code around the Anthropic C# SDK refers to a tracing type, the task behind it points to the namespace. Choosing a content mode uses `OpenTelemetryContentMode`, found in `Anthropic.Core`. Starting your own spans or reading the active one uses `ActivitySource` and `Activity`, found in `System.Diagnostics`. Injecting trace context into request headers uses `TraceContextPropagator` and `PropagationContext`, found in `OpenTelemetry.Context.Propagation`. Alongside those, the tracing setup imports three general namespaces:

```csharp
using Anthropic;
using OpenTelemetry;
using OpenTelemetry.Trace;
```